`voyage-code-4` is Voyage AI's latest-generation text embedding model for code. It is optimized for code retrieval and for agentic coding applications, and it follows `voyage-code-3`, the previous generation. Being a text embedding model, it is called with `embed()`, shown here in the `voyageai` Python package:

```python
import voyageai

vo = voyageai.Client()
texts = ["Sample text 1", "Sample text 2"]
result = vo.embed(texts, model="voyage-code-4", input_type="document")
```